Ingrid maintains a release pipeline that posts a note to Datadog after each deploy. One afternoon the network hiccups, the step runs again, and the same note appears twice.

This follows from how Datadog handles writes. According to the Datadog API reference in the `datadog-api` skill of Anthropic's claude-tag-plugins repository, none of the write endpoints are idempotent. An idempotent call has the same effect however many times it is sent, and these calls do not. Posting an event twice creates two events, and creating a monitor twice creates two monitors.

The reference's advice is to check for existence first if a retry is possible. Ingrid's pipeline can look for the event before it posts one:

```
POST /api/v2/events/search
POST /api/v1/events
```

The second call should run only when the search finds no matching event.